**Tines' goal for enterprise AI**

Tines sees itself as "a core solution that enables businesses to harness the full power of AI," said Stephen O'Brien, who leads the workflow automation company's Product team. In Anthropic's case study he stated the goal as maximizing enterprise AI adoption and driving "unparalleled return on customers' investments in AI." O'Brien described Tines' work with Anthropic as essential in this regard.